**Fetching analytics on artifacts, skills, plugins or connectors**

An organization's analytics for artifacts, skills, plugins and connectors come from four separate GET endpoints: /v1/organizations/analytics/artifacts, /v1/organizations/analytics/skills, /v1/organizations/analytics/plugins and /v1/organizations/analytics/connectors. The last path segment is also the property name in the Anthropic TypeScript SDK, so appending it to `client.organization.analytics` and calling `list` makes the request. Every endpoint has its own result type, shown beside the matching call.

```ts
client.organization.analytics.artifacts.list({ ...params })  // -> AnalyticsArtifactActivitiesPageCursor
client.organization.analytics.skills.list({ ...params })     // -> AnalyticsSkillActivitiesPageCursor
client.organization.analytics.plugins.list({ ...params })    // -> AnalyticsPluginActivitiesPageCursor
client.organization.analytics.connectors.list({ ...params }) // -> AnalyticsConnectorActivitiesPageCursor
```